**Decision guide: which SaaS terms to fight over**

Anthropic's claude-for-legal repository includes a skill called saas-msa-review, in its commercial-legal plugin, that gives Claude a method for choosing negotiation battles in SaaS subscription agreements. Its starting premise is that SaaS vendors, especially large ones, "negotiate their paper about as willingly as airlines negotiate ticket terms." For that reason, battles are picked per the team's playbook, meaning the positions recorded in `~/.claude/plugins/config/claude-for-legal/commercial-legal/CLAUDE.md`.

**Question 1: Does the playbook sort terms by priority?** The `SaaS positions` section of that file should separate three kinds of terms:

- terms the team will always push on;
- terms it fights over only for material deals;
- terms it lets slide.

Where those lines are drawn, Claude is to follow them. Where the playbook does not draw them, the instruction is to ask.

**Question 2: Which kind is this term?** A term of the first kind is pushed on in every deal. One of the second kind is contested only if the deal is material. The third kind is let go.

**Question 3: How much is at stake?** The skill names two factors for calibrating effort, contract value and switching cost. Its illustration sets a $5K/year tool with easy alternatives against a $500K/year platform that the company will build on top of, and the cheaper, replaceable tool gets the lighter touch. Both factors point the same way in that pairing: the tool is low in value and easy to leave, while the platform costs far more and will have the company's work built on it.